**Code review: labeling setting origins for a Claude Tag channel (Python)**

The function below takes a Slack channel object from the beta Claude Tag endpoints of the Claude API, parsed from JSON into a dict. It reads `sources`, which names the settings level each value comes from.

```python
def origins(channel):
    labels = {}
    for name, src in channel["sources"].items():
        if src["type"] in ("default", "slack_default"):
            labels[name] = "built-in"
        else:
            labels[name] = src["slack_channel_id"]
    return labels
```

**Comment 1.** The loop fails on `instructions`. `sources.instructions` is an array: it lists every settings level that contributes text, broadest first, in the order the text is joined, and it is empty when no level contributes. The other entries can be null, which also breaks `src["type"]`.

**Comment 2.** Merging `default` with `slack_default` mislabels values. `default` means that no level sets anything and the built-in default applies. `slack_default` means the value comes from the organization's Slack defaults, which have no identifier, so that source carries its `type` and nothing else.

**Comment 3.** Only some types have `slack_channel_id`. A `slack_workspace` source has `slack_workspace_id`, for example.

**Comment 4.** Add tests for `reply_mode`, the setting for how Claude takes part in a channel. Its source is the channel when the channel stores a mode, and it is `default` when `include_inherited=true` is used and no mode is stored.

Revised version:

```python
NAMES = {"default": "built-in default",
         "slack_default": "organization Slack defaults"}

def label(src):
    return None if src is None else NAMES.get(src["type"], src["type"])

def origins(channel):
    return {
        name: [label(s) for s in src] if name == "instructions" else label(src)
        for name, src in channel["sources"].items()
    }
```